**Q: Two of our organizations share a billing account in Claude for Government. If one maxes out, does the other get cut off too?**

That depends on which limit was hit. If one organization reaches its spend cap, the limit on what it can spend in a 5-hour or 7-day window, only that organization is refused. Other organizations on the same billing account are unaffected.

The outcome differs when the billing account itself runs out of balance. The account is the shared pool of credit, so an empty balance stops usage on self-managed seat tiers in every organization on that account, including organizations that never reached a cap. Tenant administrators can use per-organization caps to limit how much a single organization draws from the shared balance.